An integrations developer, Amara, changes how Anthropic's Ruby SDK builds an outgoing request. Her test verifies that a call went out, yet the suite complains that the test proved nothing.

The anthropic-sdk-ruby `CLAUDE.md` says that for request-shaping code, asserting on the exact wire request is what makes a test meaningful. It offers two ways. One is WebMock's `assert_requested(…) { |req| … }` paired with a real `assert_*`. The pairing matters because plain `webmock` is loaded, so `assert_requested` alone doesn't count towards `prove_it!`, the setting that makes every test assert something. That explains Amara's failure. The other way is a capturing middleware:

```ruby
request_options: {middleware: ->(req, nxt) { … }}
```

For streaming code, the guide says to serve literal SSE bytes and check `accumulated_message`.